**Getting a role spec without a kickoff meeting**

A hiring manager who needs a consistent specification for a new position doesn't have to schedule a kickoff meeting to get one. Claude Cowork can interview the manager about the role and write the spec afterward. Anthropic publishes this workflow as an HR use case with an estimated time of 10 minutes, under the title "Open a new role."